**Pointing a Claude Tag script at a different organization**

Running the same Claude Tag script against another Claude Enterprise organization means swapping credentials, not editing requests. Calls to the beta Claude Tag API don't name an organization, which leaves nothing in a request to redirect. Each one acts on whichever organization owns the credential it carries, and that credential has to belong to the organization as a whole. The value to replace is therefore the Enterprise Admin API key.